Dynamic agent generation, the runtime assembly of temporary AI agents from libraries of prompts, tools and configurations, offers advantages in resource optimization and task-specific performance, according to Anthropic's "Building Effective AI Agents" guide. A system using it can analyze each incoming request, automatically instantiate agents with precisely the required capabilities, and free those resources when the task completes, rather than maintaining pre-configured agents. The guide warns that significant challenges remain: context management complexity, emergent behavior risks and the overhead costs of dynamic creation. Organizations should approach the pattern as experimental territory.